The policy-starter skill in Anthropic's ai-governance-legal plugin closes, after producing a draft AI usage policy, with the decision tree of next steps from the team's practice profile. One common step is tuning the draft: the user walks through the `[review]` flags, resolves them with the attorney, and the skill re-runs with those decisions built in. Another is a stakeholder summary, a one-page version for the board or executive committee that explains what the policy does and doesn't do.